# Glossary for browser driver authors

Terms used by the beta browser toolset, which connects Claude's browser use tool to your own browser through the Python or TypeScript SDK.

**Driver.** Your subclass of `BetaAbstractBrowserToolset20260801`.

**Member.** A method implementing one browser action. It gets two things: the call context and its input.

**Input type.** The typed object describing a member's input, such as `BetaBrowserNavigateInput`. Python imports these from `anthropic.types.beta`; TypeScript imports them from `@anthropic-ai/sdk/resources/beta`.

**State report.** What `_browser_state` (Python) or `browserState` (TypeScript) returns. The SDK asks for it following each call that produces a result, whether the call succeeded, failed or was refused. It covers all open tabs and the changes since the prior report.

**`browser_state` block.** The final part of a successful result, built by the SDK from the state report. Error results go without it.

**`state_changes`.** The report's list of changes: opened tabs, download events, refused navigations and dismissed dialogs.

**Refused navigation.** A navigation that the driver's request hook blocked. Add one entry per block: `anthropic.tools.browser.BetaNavigationRefused()` in Python, `{ type: "navigation_refused" }` in TypeScript. Claude is told in a single line that covers all of them and names no URL.

**Dismissed dialog.** A native dialog the driver dismissed. Record it as `anthropic.tools.browser.BetaDialogDismissed(kind=..., message=...)` in Python or `{ type: "dialog_dismissed", kind, message }` in TypeScript. The first three each get a line, and any beyond that are summarized as a count.

**Text outside the block.** Where those last two kinds of entry appear. Although the driver puts them in `state_changes`, they aren't API state changes, so the SDK conveys them as text separate from the `browser_state` block.